**Before I block out an afternoon to connect our Google Cloud job to the Claude API with federation, what has to be ready?**

Workload Identity Federation from Google Cloud to the Claude API has three practical prerequisites:

1. A Google Cloud project with a workload running on Cloud Run, Cloud Functions, App Engine, Compute Engine, or GKE.
2. A user-managed Google service account attached to that workload. The Compute Engine default service account does not meet this requirement.
3. Permission in the Claude Console to create service accounts, federation issuers, and federation rules for your Anthropic organization.

Check the third item separately, because it concerns the Claude Console rather than Google Cloud. You should also be familiar with the core federation concepts before starting: service accounts, federation issuers, and federation rules.